The vendor-check skill in Anthropic's Legal Productivity Plugin starts by identifying the vendor, and it tells Claude to handle common name variations. These are full legal name versus trade name ("Alphabet Inc." vs. "Google"), abbreviations ("AWS" vs. "Amazon Web Services") and parent/subsidiary relationships. If the name is ambiguous, Claude is to ask the user to clarify. For a vendor group, such as one with multiple subsidiaries, the instruction is to ask whether to check a specific entity or the entire group.